**A wedding planning thread that outlived its server name**

Couples chat with a wedding planner bot for months. Its vendor server, attached through the MCP connector, was renamed because Claude Sonnet 5.6 rejected the old name, but stored threads still carry that name.

Besides the rename in `mcp_servers` and `tools`, each `mcp_tool_use` block sent back needs its `server_name` updated (Java, PHP: `serverName`; C#, Go: `ServerName`). That edits earlier turns, which returns errors by default on Claude Sonnet 5.6. Send the `thinking-binding-controls-2026-08-01` beta header and use `"drop_block"` until the conversation ends:

```json
{
  "model": "claude-sonnet-5-6",
  "max_tokens": 16000,
  "thinking": {
    "type": "adaptive",
    "block_binding": { "prefix_mismatch_behavior": "drop_block" }
  },
  "messages": [{ "role": "user", "content": "..." }]
}
```

The API drops the failing thinking blocks and lists them in the response's top-level `input_transformations` array. Treat the setting as a stopgap, since dropping blocks can raise output tokens.